# Timeline: the life of an element reference in the Claude Messages API browser toolset

An element reference is a string such as `"ref_7"` that identifies an element on a page for the browser tools of the Claude Messages API. It is useful for a limited stretch of a session, traced here in order.

**Stage 1: the reference is produced.** References come from the result of a `read_page` or `find` call. `read_page` returns a structured accessibility tree in which references appear in the form [ref_7], ready to serve as targets for later actions.

**Stage 2: it can narrow a read.** `read_page` output is capped at 50,000 characters. When the cap is exceeded, the read should be narrowed, either with a smaller `depth` or by passing a reference as `ref`, which returns the subtree rooted at that element.

```json
{ "ref": "ref_7" }
```

**Stage 3: it becomes a target.** Wrapped in a `BrowserRefTarget`, the reference can be handed to `scroll_to`, which scrolls the element into view. The `scroll` tool is different, since it requires a coordinate target.

```json
{ "target": { "type": "ref", "ref": "ref_7" } }
```

**Stage 4: the active tab changes.** `switch_tab` takes a required `tab_id` string and makes that tab the active one, meaning the tab that actions without a `tab_id` apply to. The reference does not carry over to the other tab, because references are scoped to the tab that produced them.

**Stage 5: the page changes.** After navigation or a major re-render the reference is stale. `read_page` and `find` are the tools that supply references for the page as it then stands.